The `tool_call` and `tool_result` roles split one use of a tool into two turns of a trace file, the JSON transcript that a `/claude-api build-eval` runner writes per case for a Claude app. A `tool_call` turn names the tool in `name` and holds the pretty-printed arguments as a string in `content`. Thinking that came before the call goes in that turn's optional `thinking` field. The `tool_result` turn holds what the tool returned.

```json
{"role": "tool_call", "name": "get_quote",
 "content": "{\n  \"symbol\": \"AAPL\"\n}",
 "thinking": "Need the current price."},
{"role": "tool_result", "content": "{\"price\": 187.42}"}
```